**Design note: routing reading to the worker in both threads and workflow runs**

*Claude Managed Agents (beta), Python SDK, research lead on `claude-opus-5-6`.*

A coordinator has two ways to hand out work. It can spawn subagent threads, each with a fresh context window, or start a workflow run, which handles work with many pieces better than a roster does. The goal of this design is that bulk reading lands on the cheap worker, "Web researcher" on `claude-haiku-5-5`, whichever path the lead takes.

The configuration goes in the lead's `multiagent` parameter, where `worker` is the agent object returned by an earlier `client.beta.agents.create` call:

```python
multiagent={"type": "multiagent_20261001",
            "subagents": {"type": "enabled", "predefined_agents": [worker.id, {"type": "self"}],
                          "inline_agents": {"type": "disabled"}},
            "workflows": {"type": "enabled", "predefined_agents": [worker.id],
                          "inline_agents": {"type": "disabled"}}},
```

**Two lists.** `subagents` and `workflows` each carry a `predefined_agents` list and an `inline_agents` setting of their own, so the worker's ID is written twice and `inline_agents` is disabled twice.

**Deliberate asymmetry.** The subagent list holds the worker and `{"type": "self"}`, which stands for a copy of the lead. The workflow list holds the worker alone. The `self` entry serves a sub-analysis that needs the lead's full capability, while a run exists to give many questions to the worker.

**Policy in the prompt.** The block says who is available, and the lead's `system` prompt says when to use each path, calling the worker by name:

> Delegate each independent, reading-heavy question to Web researcher, one self-contained task per spawn, several in parallel. When there are more questions than a few spawns can cover, start a workflow run that gives each to Web researcher.

A request with a few questions therefore calls for parallel spawns, and a request with many more calls for a run.